Permission inheritance governs what Claude can reach through a connector in Claude Enterprise. When it accesses a connector, Claude takes on the member's own permissions from the connected service. If the member can't access a specific file, channel or record in the originating system, that same permission boundary carries through the connector, and Claude working for that member can't access it either.